# Comparison: three ways to shorten a conversation with thinking blocks

Long Claude API conversations eventually need shortening. On models with preserved thinking, such as Claude Mythos 5.2 or Sonnet 5.5+, the method decides whether replayed `thinking` blocks stay valid, because each block is checked against the conversation as the client sent it. The Python script `prefix_diff.py`, which compares consecutive captured requests, shows each method differently.

**The API's threshold compaction.** This never counts as an edit. The check on `messages` begins again at the most recent threshold compaction block, and whatever precedes that block is not compared. The script states when its comparison started from such a block, so a clean result there says nothing about the older messages.

**Client-side removal of messages.** A sliding window that discards early turns while later thinking blocks are replayed rewrites what those blocks were bound to. The script names the loss:

```text
messages[1..2] removed (assistant, user)
```

Leaving summarized messages in place is also detected: summarized messages that were not removed trigger the `!` chain line, printed as `CHAIN-BREAK`.

**Dropping thinking blocks only.** This is acceptable when the remaining blocks are a contiguous window of the original sequence. The oldest may go, the newest may go, or both. Removing one from the middle, or changing the order, fails the block that follows the gap.

| Method | Outcome |
|---|---|
| Threshold compaction by the API | Not an edit; comparison restarts |
| Earlier messages removed by the client | Edit |
| Thinking trimmed from the ends | Allowed |
| Thinking removed from the middle | `CHAIN-BREAK` |

Treat `CHAIN-BREAK` as a failure the API would enforce. It is counted in the script's exit status.